**Q: What fields are on each line of a Claude API batch results file?**

Two. Each line returned by `GET /v1/messages/batches/{message_batch_id}/results` is a `BetaMessageBatchIndividualResponse` with:

- `custom_id`, the string ID you assigned to that request in the Message Batch
- `result`, a `BetaMessageBatchResult` holding the processing result for that request

What sits inside `result` depends on how the request went. It contains a Message output if processing was successful, an error response if processing failed, or the reason processing was not attempted, such as cancellation or expiration. A line for a request that expired looks like this:

```json
{"custom_id": "review-7", "result": {"type": "expired"}}
```

Don't assume every line holds a Message, because only successful results do.